**What the Admin API added on January 7, 2027**

The Admin API was extended on January 7, 2027, when it became able to manage admins. The scope came with a qualifier: the ability applied in most Claude Console organizations, which is not the same as every organization. The Claude Platform release was titled "Manage admins with the Admin API," and admins of the organization were what it covered.